**Admin controls for plugin tips and cloud MCP connectors in Claude Code**

An Enterprise organization that wants claude.ai cloud MCP connectors loaded next to `managed-mcp.json` has had a managed setting for it since Claude Code 2.1.149, named `allowAllClaudeAiMcps`. A different admin task is deciding which org marketplaces may have their plugins suggested through context-aware tips. Release 2.1.152 handled that with an allowlist, kept in the managed setting `pluginSuggestionMarketplaces`.